Credentials that must travel in a header such as `X-Api-Key` need a configuration change in self-hosted Claude Managed Agents, since by default the egress gateway can place a credential's value only in `Authorization`. Name both headers in `egress.swap_header_names`. If you listed only the new header, `Authorization` would no longer be permitted, because your list takes the place of the default. The excerpt below leaves out the gateway's other required settings.

```yaml
egress:
  gateway_enabled: true
  swap_header_names:
    - Authorization
    - X-Api-Key
```